An R&D team with a real technical problem, a proposal or an invention disclosure may want to draw patentable ideas out of it. The Patsnap IP Plugin, made by Patsnap for the Claude marketplace, covers this with a skill that preserves the supplied facts and sets them against prior art. Its output includes a list of differences and of experiments that remain to be done. The skill is ip-innovation-harvesting.